On his first day with Claude in his browser, a cautious bookkeeper named Henrik notices that it moves through several steps without asking him. He never chose that, and he worries that he'll have to change a setting every morning.

Henrik is using the Claude in Chrome side panel on a paid plan, running as a Claude Cowork session. In the Cowork side panel, the default permission mode is "Automatically approve": Claude keeps working, reviews each action for safety, blocks what it determines to be unsafe, and asks when needed.

To be asked before each action, he clicks the drop-down menu on the chat input and selects "Manually approve." One change is enough, because the side panel keeps the mode he picked for future sessions.